**Managing skills over HTTP with the Claude Skills API**

Making a new skill on Claude Platform means sending `POST /v1/skills`, which the Skills API names CreateSkill. A `GET` on the same path shows the existing skills and is called ListSkills. With a skill's ID in hand, its details come from `GET /v1/skills/{skill_id}` (GetSkill), and it is removed by `DELETE /v1/skills/{skill_id}` (DeleteSkill). No beta header is required for these calls.